**`@anthropic-ai/sdk@latest` and its OpenTelemetry companions**

The specifier `@anthropic-ai/sdk@latest` tells npm to fetch the newest Anthropic TypeScript SDK, so a single command serves as install and as upgrade when preparing OpenTelemetry tracing. A second command is conditional: run it only if the application has no OpenTelemetry SDK yet and needs to print spans to the console.

```bash
npm install @anthropic-ai/sdk@latest
npm install @opentelemetry/api @opentelemetry/sdk-trace @opentelemetry/context-async-hooks @opentelemetry/core
```